**Give me a quick checklist: setup token or our own certificates for an MCP tunnel in Claude Enterprise?**

Ask four questions. A yes to any of them points to your own certificates.

1. Is it impossible to give the deployment a setup token or access to `api.anthropic.com`?
2. Must the certificate authority (CA) key stay out of the deployment? This requires your own server certificate.
3. Do you deploy with `kubectl apply` or Kustomize? This also requires your own server certificate.
4. Should several clusters share one CA? A setup token doesn't allow that.

Four noes mean you use a setup token, and the tunnel stack's setup component creates and adds the CA and handles the proxy's server certificate.